**Code review: moving a Python agent to programmatic tool calling**

The pull request converts a Messages API loop so that Claude writes a script to call the tools, with the code execution tool running it in a container. Four comments follow.

**1. The tools aren't marked.** Adding the code execution tool is only half of the tools change. Each tool that the script may call also needs `allowed_callers`, naming version `code_execution_20260120` or later:

```python
TOOLS = [
    {"type": "code_execution_20260120", "name": "code_execution"},
    {**MY_TOOL, "allowed_callers": ["code_execution_20260120"]},
]
```

**2. The container's ID never goes back, and `pause_turn` ends the loop.** Start with `container = None`, pass `container=container` to `client.messages.create`, and handle each response like this:

```python
if resp.stop_reason not in ("tool_use", "pause_turn"):
    break
container = resp.container.id
messages.append({"role": "assistant", "content": resp.content})
if resp.stop_reason == "tool_use":
    messages.append({"role": "user", "content": run_tools(resp)})
```

Tool results are appended only for `"tool_use"`. A `"pause_turn"` response is simply sent back so the loop continues.

**3. `run_tools` handles only the first tool call.** When the script calls a tool, the response stops with `"tool_use"`, our code runs the tool, and the result goes to the script, not to Claude. Because the script can run tools in parallel, a single response may hold several calls, and `run_tools` has to run each one.

**4. Some old settings aren't supported.** `MY_TOOL` is marked `strict: true`, and the request sets `disable_parallel_tool_use`, the `tool_choice` option that allows just one tool call per response. As of October 2026, programmatic tool calling supports neither. The plan to force a tool through `tool_choice` won't work either, because `tool_choice` can't make Claude call a tool from the script.